**Who can appear as the redactor of a memory version**

Agents have no redact capability, so a `session_actor`, the actor type for an agent acting during a session, is not what turns up in practice as the redactor of a memory version. The redactor is a `user_actor`, a `service_account_actor` or an `api_actor`. For a version that nobody has redacted, the value is `null`. The Claude API's beta List Memory Versions endpoint reports it in the optional field `redacted_by` on each `memory_version` object.